Lena, who builds internal tools for a marketing agency, adds a feature that posts campaign reminders into Zoom chat, and Zoom refuses with "Scope not authorized". A scope is a permission that an app declares in its configuration. The Zoom plugin's Team Chat troubleshooting guide, in Anthropic's knowledge-work-plugins repository, says this error means a required scope is missing from the app configuration. To fix it, Lena goes to Zoom Marketplace → Your App → Scopes and adds the missing scope; the guide's example is `chat_message:write`. Adding it in Marketplace is not the last step. The guide states that users must then re-authorize the app, so Lena asks her colleagues who use the tool to authorize it again.